The worker-classification skill in Anthropic's employment-legal plugin (claude-for-legal repository) sets a limit on its own role: "This skill teaches the reasoning pattern. It does not state the law." Under that limit, every test formulation, statutory citation, threshold and carve-out used in classifying a proposed worker engagement must come from current research for the applicable jurisdiction, not from the skill's own text.